**Q: Can an MCP host look at a server's HTML before showing it to the user?**

Yes, in the design of SEP-1865, the Model Context Protocol proposal for MCP Apps (created 2025-11-21, Final status). Servers declare their UI templates in advance as resources under the `ui://` URI scheme, and tools reference them through metadata. Because the templates are predeclared, a host is able to review the HTML content before rendering it. The SEP lists this among its security mitigations for interactive UI that comes from potentially untrusted MCP servers, next to iframe sandboxing, auditable messages and user consent. It records the design as accepted, with the current specification holding the authoritative requirements.